Lab manager Felipe has an internal app that isn't one of the usual chat, mail or file tools. An MCP server exists for it, and he wants its contents to show up in his team's company-wide searches.

Anthropic's Enterprise Search plugin works with any MCP-connected source, according to its source-management skill, and new MCP servers can be added as they become available. Felipe adds the MCP server configuration to `.mcp.json` and authenticates if that is required. After that, the new source is included in subsequent searches automatically. The reason is that the plugin's search and digest commands detect and include new sources based on the tools that are available. Once the server's tools are present, both commands pick up his lab's app alongside whatever else the team has connected.